A developer on a publishing house's internal tools team wants a page that shows every Claude chat inside one editorial project. She holds only the project's ID and assumes that filtering the chat list by that value alone will be enough.

The Claude Compliance API needs one more input. On `GET /v1/compliance/apps/chats`, the `project_ids[]` filter requires at least one `user_ids[]` value in the same request. She can enumerate user IDs through the List organization users endpoint and then pass them together with the project ID:

```http
GET /v1/compliance/apps/chats?user_ids[]={user_id}&project_ids[]={project_id}
```

The same request is the first step when a classic project (`is_coordinated` is `false`) refuses deletion with a 409 because chats are attached: the chats are listed this way, deleted, and the project delete is retried.